**Machine evaluation is not human review in Claude Managed Agents**

A person sees some tool calls in advance and not others when the server is doing the judging. Calls it determines to be safe go ahead with nobody looking first. Calls it evaluates as high-risk are denied outright. Only when it reaches no determination does a call wait for the client's `user.tool_confirmation` event. No fourth result exists. This is the behavior of the Claude Managed Agents `auto` permission policy, written `{"type": "auto"}`. A tool whose calls must be reviewed by a person before they run needs `always_ask` instead.